`anthropic-version` is an optional string header on the Claude API's List Invites endpoint (`GET /v1/organizations/invites`), which lists an organization's invites. The example call sets it to `2026-10-21`. That same call authenticates with a bearer token, placing the value of the `ANTHROPIC_API_KEY` environment variable in the `Authorization` header:

```bash
curl https://api.anthropic.com/v1/organizations/invites \
    -H 'anthropic-version: 2026-10-21' \
    -H "Authorization: Bearer $ANTHROPIC_API_KEY"
```